A health system runs two separate Claude organizations, one for its hospitals and one for its research institute. The hospital side accepted Anthropic's HIPAA agreement months ago, and the institute's administrator wonders whether his people can lean on that acceptance and use whatever tools they see.

Anthropic's Business Associate Agreement (BAA) covers only the single organization that accepted it. The hospitals' acceptance does nothing for the research institute, whose own organization would have to accept the BAA to be covered.

Even inside the organization that accepted it, the BAA leaves some features out. It excludes features such as Claude Console and Cowork in the cloud, along with features currently in beta such as Claude in Office, Claude Design, Claude Slides, and Claude Docs. The administrator should treat those as outside the agreement when he writes his guidance for the institute's staff.